**Eligibility criteria approved in writing for end-customer ZDR**

Eligibility criteria approved in writing are criteria that Anthropic has approved for deciding which of your customers (end customers) qualify for zero data retention (ZDR) on Claude Platform. If you have them, apply them to each end customer, and record three things: the criteria, the date, and the result. If Anthropic hasn't approved your criteria in writing, get Anthropic's eligibility list.